# Which request retrieves a Message Batch on your platform?

A Message Batch is looked up by ID with a GET request ending in `/v1/messages/batches/{message_batch_id}`. The host, the credentials and the placement of the workspace ID depend on where you access Claude.

**Claude API directly.** Use `api.anthropic.com` with your API key as a bearer token. This example names no workspace.

```bash
curl https://api.anthropic.com/v1/messages/batches/$MESSAGE_BATCH_ID \
    -H 'anthropic-version: 2026-10-21' \
    -H "Authorization: Bearer $ANTHROPIC_API_KEY"
```

**Claude Platform on AWS.** The host includes your AWS region, the request is signed with AWS SigV4, and the workspace ID goes in a header.

```bash
curl https://aws-external-anthropic.$AWS_REGION.api.aws/v1/messages/batches/$MESSAGE_BATCH_ID \
    -H 'anthropic-version: 2026-10-21' \
    --aws-sigv4 "aws:amz:$AWS_REGION:aws-external-anthropic" \
    --user "$AWS_ACCESS_KEY_ID:$AWS_SECRET_ACCESS_KEY" \
    -H "x-amz-security-token: $AWS_SESSION_TOKEN" \
    -H "anthropic-workspace-id: $ANTHROPIC_AWS_WORKSPACE_ID"
```

**Google Cloud, Anthropic managed.** The bearer token comes from gcloud, and both the project and the workspace ID sit in the URL path.

```bash
curl https://claude.googleapis.com/v1/projects/$ANTHROPIC_GOOGLE_CLOUD_PROJECT/locations/global/workspaces/$ANTHROPIC_GOOGLE_CLOUD_WORKSPACE_ID/invoke/v1/messages/batches/$MESSAGE_BATCH_ID \
    -H 'anthropic-version: 2026-10-21' \
    -H "Authorization: Bearer $(gcloud auth application-default print-access-token)"
```

Comparing the three shows how the optional headers of the Retrieve a Message Batch endpoint are used. All three requests send the string header `anthropic-version` with the value `2026-10-21`. Only the AWS request sends `anthropic-workspace-id`, also a string. The third optional header, `anthropic-beta`, takes an array of `AnthropicBeta` values and appears in none of them.